Eight PDB entries, 7XYQ, 7XAD, 1QYS, 3QWQ, 4HRN, 2QYJ, 3MZW and 3BX7, supply a set of research-stage comparison proteins for designed miniprotein binders. In that order they hold the de novo PD-L1 binders DBL1_03 and DBL2_02, the non-binding de novo fold Top7, an adnectin against EGFR, the DARPin H10-2-G against HER2, an unselected consensus DARPin, the affibody ZHER2:342 against HER2, and an anticalin against CTLA-4. They are the 8 research references among the 24 proteins in Binder Gauntlet's back-tests developability panel.